A greenhouse-monitoring agent keeps one note on watering schedules, and the grower wants to know why the schedule drifted this month. The developer's workaround so far has been a nightly copy of the note into a spreadsheet.

Claude Managed Agents already tracks this. In a memory store (beta), which holds an agent's notes across sessions, every change to a memory produces an immutable memory version. The list call returns versions newest first, and `memory_id` narrows the history to a single memory. Each entry carries an `id` and an `operation`. In Python, with `store` and `mem` as the store and memory objects:

```python
versions = client.beta.memory_stores.memory_versions.list(
    store.id,
    memory_id=mem.id,
)
for version in versions:
    print(f"{version.id}: {version.operation}")
```

Versions are kept for 30 days after being written, though a live memory's recent versions stay regardless of age. Longer history requires exporting versions through the API.